**Does my prompt-trimming code need new size constants after migrating?**

*Our app trims conversation history to fit each model's context window, the limit on how much the model can work with in a request. We're moving from the Claude API to Claude Models on Google Cloud (Anthropic managed). I've heard cloud versions often have different maximums.*

Your constants can stay as they are, provided you keep calling the same models. Context window sizes on Claude Models on Google Cloud (Anthropic managed) are the same as on the Claude API.

The limit belongs to the model, so keep your values keyed by model. If you switch to a different Claude model during the migration, look up that model's context window on the Claude API and use the same figure here.